**Must I install Claude Code separately before using the Claude Agent SDK?**

*A colleague told me Claude Code always has to be on the machine first or the SDK won't run. True?*

Usually not. The TypeScript and Python Claude Agent SDKs each bundle a native Claude Code binary, so most installs need no separate Claude Code install.

Some installs do end up without the bundled binary. In Python, this happens when pip installs the source distribution instead of a platform wheel, for example on ARM64 Windows. In TypeScript, it happens when the install skips npm optional dependencies, as `npm ci --omit=optional` does. Installing Claude Code natively works for both cases: the Python SDK finds it on your `PATH`, and the TypeScript SDK needs `pathToClaudeCodeExecutable` set to its path. TypeScript users can instead reinstall without skipping optional dependencies.